**`updatedInput` in Claude Code's secret-redacting hook**

`updatedInput` is the field a PreToolUse hook returns, together with a `permissionDecision` of `allow` or `ask`, to rewrite a tool call before Claude Code runs it. It replaces the entire input object, so any field the hook does not echo back is lost. The redact-secrets hook for the Bash tool handles this by starting from the full original `.tool_input` and modifying only `.command` in `jq`:

```
updatedInput: (.tool_input | .command |= gsub("sk_live_\\w+"; "REDACTED"))
```

All other fields pass through unchanged.